**Q: If I read it correctly, the batch archiving example in the Zoom plugin for Claude runs once a day but looks back a whole week, and it skips meetings it already saved. Have I got that right?**

Yes, on all three points. In the Recording & Transcription guide of the partner-built Zoom plugin (anthropics/knowledge-work-plugins), the function `downloadPendingRecordings` lists Zoom cloud recordings from the last 7 days. It loops over the returned meetings and archives one only when its `meeting.uuid` has not already been archived. A cron schedule runs the function daily.

```javascript
for (const meeting of response.data.meetings) {
  if (!isArchived(meeting.uuid)) {
    await archiveRecording(meeting);
  }
}

// Run daily
cron.schedule('0 0 * * *', downloadPendingRecordings);
```

The first block sits inside `downloadPendingRecordings`, where `response` holds the list of recordings.